**Registered `https://app.example.com/oauth`, sent `https://app.example.com/oauth/acme`, and my handler got nothing, not even an error. Why?** *I thought subpaths of a registered URL counted.*

Subpaths don't count in Claude Platform OAuth (beta). `auth.claude.com` requires the `redirect_uri` to match one of your app's registered URIs exactly, with no prefix matching and no wildcards. Either send `https://app.example.com/oauth` unchanged or register the longer URI.

The silence is expected too. `auth.claude.com` sends errors to a redirect URI only when it matches a registered one. For any other value it doesn't redirect the browser, so your handler is never called.

Exact matching has a single exception: a local-development URI registered with an asterisk as its port, such as `http://localhost:*/callback`, matches any port.